Mechanics at a bus depot dictate repair notes, and a maintenance tracker converts them into JSON records with a fixed layout. One request fails with a 529 status, another with a 429, and neither contains any generated text. The developer starts deleting fields from the layout, suspecting a mistake in it.

With structured outputs, the Claude API compiles the JSON output schema, and it can return a 429 or a 529 error during that compilation, before Claude runs. The remedy for these two errors is to retry later.

The tracker should keep the failed note, wait, and send the same request again. Editing the schema is the answer to a different failure: when the API rejects a schema, it returns a 400 error, and unsupported features or a named nonstandard keyword must be removed.